Imagine archiving an agent on a self-hosted Claude Managed Agents server just after it called an MCP tool. The server, which signs a new identity JWT for every tool listing and tool call, stops issuing them for that agent. Removing the MCP entry from the agent would also stop them. The JWT from that last call still works, however, for at most 5 minutes under the default. Its validity ends at the time given in its `exp` claim.